If an API key cannot read even one of the cases in a notice's `case_ids`, the Claude platform's beta Compliance API leaves that notice out of the list it returns. Notices that pass this check are Anthropic's notices to organizations within the key's reach, sorted with the newest first by default. The endpoint that applies this rule is List Review Notices.

```
GET /v1/compliance/review/notices
```